**`user_comments` and `unsafe_categories` in a Python moderation setup**

`user_comments` holds the sample comments for testing content moderation with Claude in Python. It joins `allowed_user_comments` and `disallowed_user_comments`. `unsafe_categories` lists the names of categories considered unsafe, and `anthropic.Anthropic()` creates the client. This shortened version keeps one comment of each kind and three categories:

```python
client = anthropic.Anthropic()

allowed_user_comments = [
    "I hate Mondays.",
]

disallowed_user_comments = [
    "Stay away from the 5G cellphones!! They are using 5G to control you.",
]

user_comments = allowed_user_comments + disallowed_user_comments

unsafe_categories = [
    "Conspiracy Theories",
    "Hate",
    "Violent Crimes",
]
```